# Design note: a token dashboard built on Claude for M365 telemetry

This note covers a dashboard fed by a custom OpenTelemetry collector for Claude for Excel, PowerPoint, Word, and Outlook. Such collectors are open to Claude Enterprise organizations and to direct-provider deployments on Amazon Bedrock, Google Cloud Vertex AI, Microsoft Foundry, or an LLM gateway.

**Main conversation.** Each model call has an `agent.stream` span. When the call completes, the counter `office_agent.token.usage` appears on it as a span event, once for every token type whose count is nonzero. The event has `token_usage.type` (`input`, `output`, `cacheRead`, or `cacheCreation`), `token_usage.model`, and `token_usage.token_count`. The dashboard reads the span attributes `input_tokens`, `output_tokens`, `cache_read_tokens`, and `cache_creation_tokens` instead. They hold the same counts, and a collector limited to some content categories receives the event stripped of its attributes. Summing both would double the totals.

**Requests made by tools.** Visual checks of slides and documents, PowerPoint slide workers, and the check behind Word's `explain_edits` tool report on `agent.subagent_stream` spans, one per request. Completed ones always have `model`, `input_tokens`, and `output_tokens`. Cache counts, `max_tokens`, and `stop_reason` are treated as optional because they depend on the tool.

**Summarization.** As context nears the window limit, the add-in summarizes the conversation automatically and emits `agent.compaction` under the turn's root span, `agent.query`. A panel charts `compaction.pre_tokens`, `compaction.post_tokens`, and `compaction.tokens_saved`, split by `compaction.trigger`: `reactive` means the request was too long, and `proactive` means the summary ran ahead of that.

**Out of scope.** No panels are planned for Excel cell-edit collisions or Word document-edit counts. The add-in's other counters are neither sent to custom collectors nor placed on spans.